Tomás inherited an old video page for a yoga studio's online classes, and the method it uses to draw participants' cameras isn't working for him. The code calls `renderVideo()`. The Zoom plugin's video-sdk/web skill, which covers the Zoom Video SDK for Web, says that `renderVideo()` is deprecated and that `attachVideo()` should be used in its place.

The replacement takes two steps. Calling `attachVideo()` returns a VideoPlayer element, and the app then appends that element to the DOM, the browser's tree of page elements. Tomás therefore needs to swap the call and add the returned element to the spot on the page where the video belongs. The skill's `examples/video-rendering.md` guide holds the `attachVideo()` patterns, and the skill is based on Zoom Video SDK for Web v2.3.x.